**Path parameters of Delete a Memory (Amazon Bedrock)**

`memory_store_id` and `memory_id` are the two path parameters of Delete a Memory, a beta endpoint of the Claude API on Amazon Bedrock. Both are strings. `memory_store_id` is the ID of the memory store that holds the memory, and it has the form `memstore_...`. `memory_id` is the ID of the memory to delete, and it has the form `mem_...`. The store ID comes first in the path:

```
DELETE /anthropic/v1/memory_stores/{memory_store_id}/memories/{memory_id}
```